**I'm writing the proxy service block for a local Claude MCP tunnel from memory. What are the image and the config mount?**

Here is the `mcp-proxy` service from the MCP tunnels quickstart for Claude Platform (research preview):

```yaml
mcp-proxy:
  image: us-docker.pkg.dev/anthropic-public-registry/images/mcp-proxy@sha256:d243d30642d39857a0579e465cb3b9bf3ae7c1141e83143bb6856777a31467a5
  volumes:
    - ./config/mcp-proxy.yaml:/etc/mcp-gateway/config.yaml:ro
    - ./data:/data:ro
  restart: unless-stopped
```

The image is `us-docker.pkg.dev/anthropic-public-registry/images/mcp-proxy`, referenced by a sha256 digest rather than a tag. You edit `./config/mcp-proxy.yaml` on the host, and the container receives that file read-only at `/etc/mcp-gateway/config.yaml`. The directory in the container path is `mcp-gateway`, which is easy to misremember. The second volume supplies the TLS certificate and key.